An Admin API key is the wrong credential for editing a workload identity federation rule in the Claude API, because those keys are not accepted for that operation. What the call needs is an OAuth access token scoped `org:admin`, sent in the `Authorization: Bearer` header. It can come from `ant auth login --scope org:admin` or from a workload identity federation rule. The beta operation with this requirement is Update Federation Rule, at `POST /v1/organizations/federation_rules/{federation_rule_id}`.